Embedding, linking and referencing an upload are the three ways to supply a picture in a Claude API request. Embedding puts base64-encoded data in the request body and is marked `"type": "base64"`. Linking names an image hosted online and is marked `"type": "url"`. Referencing uses the `file_id` that the Files API returns after a single upload and is marked `"type": "file"`. Only embedding is available on Claude Models on Google Cloud (Google managed) and on Amazon Bedrock. All three are source types of the `image` content block; this Python dictionary uses linking:

```python
{"type": "image", "source": {"type": "url", "url": "https://platform.claude.com/docs/images/vision-example.jpg"}}
```